A team porting a large legacy billing codebase lets a Claude coding agent run for hours. They also have one thorny design question that deserves the most thorough analysis available. They want to give both jobs more capability than usual.

The top two levels of the effort parameter, which controls Claude's token spending, cover these cases. Both are available on most models that support effort.

`xhigh` extends capability for long-horizon work. Its typical use is agentic and coding tasks that run longer than 30 minutes with token budgets in the millions, which describes the port.

`max` is the absolute ceiling of capability. Only the output token limit constrains its spending, and it is meant for tasks that demand the deepest possible reasoning, like the design question.

In the Messages API with the Python SDK, they pass `output_config={"effort": "xhigh"}` or `output_config={"effort": "max"}`. Model-specific recommendations override this general guidance.